# FAQ: `Ctrl+Enter` in Claude Code doesn't do what I expected

In an interactive Claude Code session, text submitted while Claude works goes into a queue. `Ctrl+Enter` sends the queued messages without waiting, and any draft in the input box is queued behind them.

**Why did `Ctrl+Enter` just add my draft to the queue?**
Check three things. The key requires Claude Code v2.1.275 or later. In shell mode, where the input begins with `!`, it does nothing more than queue the command. Finally, some terminals don't report extended keys, so Claude Code receives a plain `Enter` and queues the draft.

**What can I press if my terminal is the problem?**
`Ctrl+X Ctrl+S` works in any terminal. It is bound to the same action as `Ctrl+Enter`, named `chat:sendNow`.

**Will the key stop the test run Claude started?**
Not on v2.1.281 or later, provided the work can move to the background and no `!` shell command is queued ahead of your messages. Shell commands, subagents, and other such work are backgrounded and continue running, and Claude reads your messages within the same turn.

**Then why was my turn interrupted?**
There are several possible reasons:

- Claude was only writing a response.
- Claude was running something that can't move to the background.
- You had queued a `!` shell command ahead of your messages, which makes the key interrupt the turn.
- Your version predates v2.1.281, where the key interrupted the turn even when the work could have been backgrounded.

In the first two cases, Claude Code interrupts and sends your messages next.